**Q: Are there non-beta methods for analytics, spend limits and RBAC in the Anthropic C# SDK, or am I stuck with beta ones?**

Generally available (GA) methods exist for all three. Version 13.4.0, released on 2026-11-02, added them for analytics, spend limits and RBAC (role-based access control), so that is the release to move to or past.

Two other additions in 13.4.0 may matter when you upgrade. It introduced the session error types `tool_use_limit_reached_error` and `compaction_limit_reached_error`, which code that inspects session errors should account for. It also added the `user_profile_id` field to External Keys and to Workspaces.